**Code review: is enumerating seven methods the same as `null` in a Claude Tag block entry?**

*My teammate's script expands our method constant into the full list for block entries. I say it's equivalent to `null` and more readable. Right?*

The two aren't equivalent. In the Claude Tag API (beta, Claude Enterprise organizations only), a block entry is a Bundle domain entry that refuses requests, and it blocks just the methods named in `methods`. The field accepts `GET`, `HEAD`, `POST`, `PUT`, `PATCH`, `DELETE` and `OPTIONS`, but other HTTP methods exist. A `PROPFIND` request isn't blocked by an entry that spells out all seven. Have the script send `null` when it means every method:

```json
{
  "match": {"hosts": ["files.example.com"], "methods": null},
  "action": {"type": "block"}
}
```